**Q: New to all this. If I want Claude using skills and MCP together, what do I set up first?**

Start with the connection. The getting-started advice in Anthropic's article "Extending Claude's capabilities with skills and MCP servers" (December 19, 2025) is: "Connect an MCP server, then add a skill that uses it." A Model Context Protocol (MCP) server gives Claude access to an external system, and a skill supplies instructions for what to do with that access. With Notion, the connection lets Claude search your workspace, and a meeting prep skill then specifies which pages to pull from and how to format the document. Anthropic warns about conflicting instructions: if the server says to return JSON and the skill says markdown tables, Claude has to guess which is right.